**Q: I've managed Meta Ads for years and I clone ad sets constantly. Can the Windsor.ai plugin for Claude do that, and what else does it handle there?**

Duplicating ad sets is one of the Meta Ads actions in the Windsor.ai plugin listing. The plugin can also create campaigns, ad sets and image or video ads. For editing, it covers targeting, bids and creative. It sets budgets, pauses or enables, and boosts posts as well. Two conditions from the listing apply to this work: Claude asks the user to confirm each change before it runs, and new campaigns, ad sets and ads are created paused.